Each time Bronwen changes the backend of her contractor-search tool, she opens a browser, fills in a ZIP code in the tool's panel and reads the results by eye. What she really wants is the raw data the tool returns, so that a script can compare it with the expected values.

Her tool is an MCP App, meaning an MCP tool that carries a UI widget, and the MCP Inspector CLI can fetch its full result payload with no browser:

```bash
mcp-inspector --cli --transport http --server-url https://example.com/mcp \
  --method tools/call --tool-name <tool> --tool-args-json '{"zip":"10001"}' --format json
```

The `--tool-name` flag selects the tool, `--tool-args-json` supplies its arguments as JSON, and `--format json` asks for JSON output. This differs from the CLI's `--app-info` probe, which reads the UI resource and never calls the tool. Bronwen needs a browser only when she inspects the rendered widget.